Dev covers an agricultural technology company whose management keeps quoting a huge market figure. He wants to show how much of it the company could plausibly turn into sales. The Total Addressable Market (TAM) part of the initiating-coverage skill's report template, in the equity-research plugin of Anthropic's anthropics/financial-services GitHub repository, works in two stages.

First it sizes the whole market: current TAM (2025), projected TAM (2030), the CAGR (compound annual growth rate), a breakdown by segment, and a TAM growth chart showing expansion over time by segment. Then it narrows that figure to the company's market opportunity, moving from total TAM to serviceable TAM, to the company's realistic share, to implied revenue potential:

```
Total TAM (2030):                $XXbn
Serviceable TAM:                 $XXbn
Company's Realistic Share:       XX%
Implied Revenue Potential:       $XXbn
```